`anthropic.Anthropic()`, the default client in Anthropic's Python SDK, reads its Admin API credential from the environment: an Admin API key from `ANTHROPIC_API_KEY`, or an access token from `ANTHROPIC_AUTH_TOKEN`. The Admin API manages a Claude Platform organization in code.

```python
client = anthropic.Anthropic()
organization = client.organization.retrieve()
```

While `ANTHROPIC_API_KEY` is set, both the SDK and the `ant` CLI use the key and not the token. Run `unset ANTHROPIC_API_KEY` before admin work that depends on the token.